A gym owner making a short promotional video from his terminal wonders why some questions arrive as clickable choices while a plain yes-or-no question comes as a line of text. He is working through the QuickDesign skill, part of the quickdesign plugin in the anthropics/claude-plugins-community repository, and its confirmation rules draw that line on purpose. The `AskUserQuestion` tool presents a picker of 2-4 options, each with a `description` naming a tradeoff in cost, quality, time or capability. That suits a choice such as 1080p at ~480cr (credits) per 12s segment against 720p at ~360cr. A yes/no question with no meaningful tradeoff gives those descriptions nothing to say. For that case `confirmation-rules.md` tells Claude to skip the tool, and its instruction is two words long: "just ask." The owner gets an ordinary sentence and replies yes or no.